A startup founder is sketching next quarter's roadmap and cannot decide whether to design around the limits of today's model or assume those limits will move.

Yusuke Kaji, General Manager of AI for Business at Rakuten, took a position in Anthropic's July 2026 article about his company. He held Anthropic to its own advice: build for the model coming in three or six months rather than the one in front of you.

Kaji also thought the best uses of the current model were still undiscovered. "I think we as a society still haven't found the model–task fit yet for Claude Fable 5," he said, "but it already stands out as a model that crossed the line and came over to our world." The founder can take from this both Kaji's planning horizon of three or six months and his July 2026 judgment of Claude Fable 5.